Diego's team has a helper script, and he keeps telling Claude its full path in every session. He would like Claude to call it by name alone, including on a colleague's setup where Claude runs commands through PowerShell.

A Claude Code plugin handles this with a `bin/` directory at the plugin root. While the plugin is enabled, files in `bin/` are on the `PATH` of the Bash tool's shell, so Claude can run them as bare commands with no path in front.

PowerShell needs one check. A command that Claude runs with the PowerShell tool outside the sandbox also finds those files on its `PATH`. A sandboxed PowerShell command does not find them. If the colleague's PowerShell commands run inside the sandbox, the bare name won't resolve there, even with the plugin enabled.